# How to deploy one credential helper configuration to Windows, macOS and Linux

Claude Desktop on 3P can obtain its inference token from a credential helper, an executable that prints the token to stdout. These steps let a single configuration serve a fleet with mixed operating systems.

1. **Install the helper on every device.** Choose a folder that only administrators can change.

2. **Set both full paths.** `inferenceCredentialHelper` holds the macOS and Linux path, and `inferenceCredentialHelperWindows` holds the Windows path.

   ```json
   {
     "inferenceCredentialHelper": "/opt/corp/bin/corp-cred-helper",
     "inferenceCredentialHelperWindows": "C:\\Program Files\\Corp\\cred-helper.exe",
     "inferenceCredentialHelperArgs": ["--environment", "production"]
   }
   ```

   Macs and Linux machines ignore the Windows key. A Windows machine runs its own executable, and the arguments, timeout, cache time and environment variables stay the same as for the main helper.

3. **Match argument parsing to the Windows file type.** A `.exe` or `.ps1` helper gets each value as written, just as helpers on macOS and Linux do. A `.cmd` or `.bat` helper gets every argument inside double quotes and should read `%~1`, `%~2` and so on to strip them.

4. **Encode the argument array for the delivery channel.** In a macOS configuration profile or the Windows registry, `inferenceCredentialHelperArgs` is written as a JSON string, like the other array-typed keys. The value is then a string whose text is `["--environment", "production"]`.

5. **Use the right names if a bootstrap server delivers the configuration.** A bootstrap server can send both the arguments and the Windows path, subject to the user-consent rule that governs the helper path. In the nested response format, `bootstrap-config-v2`, they are named `args` and `commandWindows`, and they sit beside `command` in `inference.credential`.